**Automatic translation of MCP tools for Bedrock in the course project**

Learners in the Claude Academy course "Claude with Amazon Bedrock" do not have to write the conversion from MCP tool definitions to the slightly different format that Amazon Bedrock requires. The course's Python project already translates them automatically into a form Claude understands. The code responsible lives in `core/bedrock.py`, in a function named `to_bedrock_tools`.